Model names that start with `anthropic.` or `global.anthropic.` signal one specific platform. Claude Haiku 5.5 appears there as `anthropic.claude-haiku-5-5`, while Claude Sonnet 5.6, Opus 5.6 and Fable 5.2 appear as `global.anthropic.claude-sonnet-5-6`, `global.anthropic.claude-opus-5-6` and `global.anthropic.claude-fable-5-2`. Every other platform uses the plain Claude API IDs for these models; the prefixed forms belong to Amazon Bedrock. They are bedrock-mantle endpoint IDs, unless a model is served only on bedrock-runtime, in which case the inference profile ID is given.